When `respx` or `pytest-httpx` mocks miss Claude API calls, or when Sentry's `httpx` integration or OpenTelemetry's `HTTPXClientInstrumentor` doesn't trace them, the default behavior of the Anthropic Python SDK explains it. These tools patch the `httpx` package, while the SDK uses its fork, `httpx2`. The fix is a process-wide redirect of `import httpx` to `httpx2`. One call at startup does it, provided that no code has imported `httpx` yet: `httpx2.alias_httpx()`.

```python
import httpx2

httpx2.alias_httpx()  # must precede any import of httpx
```